**Is there anything in the Claude marketplace for working with the Scandit Data Capture SDK? I'm about to wire it into an app and I'd like my AI agent to have some help.**

Yes. The Claude marketplace lists a plugin called Scandit SDK, and its purpose is integration work with the Scandit Data Capture SDK. What the plugin provides is a set of AI agent skills aimed at that integration. Keep the two names apart: the Scandit Data Capture SDK is the software kit being integrated, while Scandit SDK is the name of the marketplace plugin that supplies the skills. The listing is at https://claude.com/marketplace/plugins/scandit-sdk.